# How to debug unexpected behavior in a Managed Agents session

These steps use the session viewer, the Claude Console tool for inspecting what an agent did in a Claude Managed Agents session. There is nothing to enable, because the viewer is always on for Managed Agents. It is in beta for all models on the Claude API and on Claude Platform on AWS, and the required beta header is `managed-agents-2026-04-01`. Only Developers and Admins can open it.

1. **Open the session.** Go to `platform.claude.com/sessions` and select it from the list.
2. **Look for errors.** A session reports errors as `session.error` events. The Inspector, a resizable side panel, has an **Events** tab that lists every raw event on the current thread. Select an event to read its JSON.
3. **Check the tools.** Failed tool calls often account for surprising agent behavior. The Inspector's **Tools** tab shows failures for each tool, next to call counts and median duration. Select a tool to see its calls, then jump to one in the transcript to read the result.
4. **Ask the agent to report on itself.** Put logging instructions in the system prompt so that the agent summarizes its actions and findings. For example:

```text
When you finish, summarize what you did and what you found.
```

**How long the evidence lasts.** Sessions are stateful resources, and a transcript persists until you delete it, so finish investigating before deleting. Managed Agents (`/v1/agents`, `/v1/sessions`, `/v1/environments`) is not eligible for zero data retention (ZDR), with an exception for self-hosted Managed Agents under Legacy ZDR. It is not eligible for HIPAA either, and that applies to every sub-feature.